Listing ported numbers, getting their details, and listing peering or carrier peering phone numbers are read operations in Zoom Phone, and the Zoom plugin's classic OAuth scopes reference in anthropics/knowledge-work-plugins places them under `phone_peering:read:admin`. Changing the peering numbers, by adding, updating or removing them, sits under a different classic scope, `phone_peering:write:admin`, described as viewing and managing the E164 numbers sent via the peering API.